**Troubleshooting: `access_denied` while linking a customer (Claude Platform OAuth linked billing, beta)**

*Symptom.* A person goes to approve a link between their Claude organization and your app. Your redirect URI then receives `error=access_denied` together with your `state` value, and nothing is linked.

*Step 1: read `error_description`.* The text `the request cannot be approved for this organization` is specific: the organization that the person selected can't approve your app. Ask them to pick a different one. The text `the user declined the request` is not specific. It appears when someone clicks **Cancel**, when the approval page had no organization to offer, and when your own app is misconfigured, so it is no proof of a refusal.

*Step 2: rule out your app.* Two causes are yours to fix, so check them before involving the person.

- If the **Who can link** setting reads "only" after your organization's name, nobody can link the app. Open the app's **Settings** tab, select **Any Claude user**, and click **Save changes**.
- If the app isn't live, a person missing from its **Test users** list can't link, and the error arrives once they click the button that returns to your app. Add them as a test user, or publish the app.

*Step 3: talk to the person.* When both settings are in order, tell them that linking didn't complete, without assuming they said no. Ask them to check which Claude account they signed in with and what role they hold in the organization they want to link.

*Step 4: retry.* Create a new pushed authorization request and send the person to approve again.